**Q: Testing whether my prompts are any good: is that taught in the Claude Vertex AI course?**

Yes, in the Prompt evaluation module, which is the second module of the Claude Academy course "Claude with Google Cloud's Vertex AI". An eval, short for evaluation, is the term the lessons use. After an opening lesson called "Prompt evaluation", the module covers "A typical eval workflow", "Generating test datasets" and "Running the eval". Grading gets two separate lessons: "Model based grading" and then "Code based grading". The module ends with a quiz on prompt evaluation. It is placed before the Prompt engineering techniques module, so the course teaches evaluating prompts first.